Requests that lack an approved ID can be refused by Anthropic after Enterprise Frontier Safeguards (EFS) is enabled in a workspace on Claude Platform. A platform converting a workspace with live traffic avoids those refusals by preparing beforehand: it relocates any other traffic, and for the workspace's customers it obtains approval and includes the IDs in their requests. The records being approved, and the source of those IDs, are the customers' user profiles.